**Q: Could someone list every argument I can hand to `ClaudeLanguageModel` when I create it? Mostly curious about where requests go by default.**

`ClaudeLanguageModel` is the entry point of Claude for Foundation Models, the beta Swift package for Apple's Foundation Models framework. The two arguments in a basic call are `name:`, a `ClaudeModel` value like `.opus5_5` or `.sonnet5`, and `auth:`, the credential, for instance `.apiKey(...)`:

```swift
let model = ClaudeLanguageModel(
  name: .opus5_5,
  auth: .apiKey(ProcessInfo.processInfo.environment["ANTHROPIC_API_KEY"] ?? "")
)
```

Beyond those, the initializer accepts `baseURL`, `timeout` and `serverTools`, as well as `fixedEffort:` for pinning an effort level on every request. Leave `baseURL` alone and requests go to its default, `https://api.anthropic.com`.